**Q: I don't see anything MCP-related in Claude for Desktop at all. I figured the controls would be there from the start. Did I miss a step?**

Probably. The Model Context Protocol (MCP) UI elements appear in Claude for Desktop only when at least one server is properly configured. You add servers in `claude_desktop_config.json` under the `mcpServers` key. Each server sits under its own name and has a `command` and `args`, which together tell Claude for Desktop how to launch it:

```json
{
  "mcpServers": {
    "weather": {
      "command": "java",
      "args": [
        "-jar",
        "/ABSOLUTE/PATH/TO/PARENT/FOLDER/weather/build/libs/weather-all.jar"
      ]
    }
  }
}
```

This macOS/Linux entry declares a server named "weather" that is started by running `java -jar` on that JAR. Save the file and restart the app afterwards.